Following the hint in an error message, Gabriel pasted his tool server definitions into `~/.claude/settings.json`. Claude Code never picked them up.

He works behind a Claude apps gateway, where Claude Code doesn't fetch feature flags, so `claude import`, which is enabled by such a flag, stays unavailable. Its message names `~/.claude/settings.json`, but of the configuration that `claude import` carries, that file holds only the permission mode. Claude Code doesn't read MCP servers from it.

Wherever feature-flag fetching stays off, the configuration has to be set up manually. Gabriel adds each MCP server with `claude mcp add`, then creates the `CLAUDE.md` files, skills and commands, and subagents he wants to carry over. The permission mode is the one piece that he sets in `~/.claude/settings.json`.